**Q: Is there a `CMA_` environment variable for registering extra models with a self-hosted Claude Managed Agents server?**

No. Changes to the server's built-in model catalog go in `models.settings`, which is file only and has no default. The settings file is `compose.config.yaml` on Docker Compose, or the `server.config` value of the server Helm chart on Kubernetes.

Entries are keyed by model ID, and each one either changes a model in the catalog or adds a new one. For a model that's already in the catalog, list only the fields that you want to change, because a field that you leave out keeps its built-in value. A model that you add can have required fields, such as `fast_supported`. Restart your servers after editing the file.